**I'm an Owner, and our Inference hooks breaker is tripped. Can I edit the settings while Anthropic's automatic recovery runs in the background?**

Editing ends that background process. In Inference hooks for Claude Enterprise organizations, the circuit breaker stops enforcement after sustained failures of your AI security server, the HTTPS service that returns verdicts. Anthropic then periodically sends a test prompt to see whether the server has recovered. Configuration changes by an Owner stop those automatic checks.

You don't depend on them, though. An Owner can turn **Enforce verdicts** back on at any time. If you change the configuration during a trip, plan to switch **Enforce verdicts** on yourself once the server is healthy.